**Q: Honestly, this human-agent team advice sounds like ordinary good management. Clear owners, written decisions, retros. Is any of it actually new?**

You're largely right, and Claude Academy's course on building effective human-agent teams says so: most of these practices were healthy team habits long before agents existed. What changes is the price of neglecting them, because agents make the habits costlier to skip. Written decisions show why. For an agent, whatever isn't written down and accessible doesn't exist, so a decision left in a meeting or a DM never reaches it. The course's checklist applies familiar habits with agents included, such as a roster with one owner per recurring job, a pinned and measurable goal, and a weekly retro.